**On-call runbook: raising log detail on a Kubernetes install of self-hosted Claude Managed Agents**

Use this procedure to move the server's `logging.level` setting from its default, `info`, to `debug`.

**Edit.** On Kubernetes the server's one YAML settings file is the `server.config` value of the server Helm chart. In your values file, put this inside that YAML:

```yaml
logging:
  level: debug
```

**Pick the archive.** Work from the top directory of the archive for the release that is installed now. The chart deploys the image of its own release unless your values set `image.tag` or `image.reference`. A newer archive could therefore upgrade both the servers and the database, skipping the backup that an upgrade calls for.

**Run the Helm command.** Append every values file and every `--set` value that the servers currently use, because Helm can drop any that are missing from the command.

```bash
helm upgrade cma-server kubernetes/server/chart --namespace cma-server --wait
```

**Restart the servers.**

```bash
kubectl -n cma-server rollout restart deployment -l anthropic.com/role=server
```

**Watch the rollout.**

```bash
kubectl -n cma-server rollout status deployment -l anthropic.com/role=server --timeout=5m
```

**If the status check fails,** don't hand the problem to the next shift. When the new servers can't start, the old ones carry on with the previous settings, but that lasts only until they restart. Correct the problem immediately and confirm that the rollout completes. If you need to look up a common key while doing so, `cma-server.example.yaml` at the top of the archive annotates those keys.